**Thinking blocks must be passed back correctly in tool use**

A thinking block holds Claude's reasoning. When a Claude API application combines adaptive thinking with tool calls, handling these blocks becomes part of the job: the application passes them back, and it has to do so correctly. This holds with one tool call and with several. Anthropic teaches the step in the cookbook entry "Use thinking with tools," alongside the combination itself.